`https://api.anthropic.com/v1/compliance/apps/sessions/local` answers a GET with the Compliance API's list of Claude Enterprise sessions from users' machines. Send the Compliance Access Key in `x-api-key`, set `anthropic-version: 2026-10-21`, and URL-encode the query parameters:

```bash
curl --fail-with-body -sS -G \
  "https://api.anthropic.com/v1/compliance/apps/sessions/local" \
  -H "x-api-key: $ANTHROPIC_COMPLIANCE_ACCESS_KEY" \
  -H "anthropic-version: 2026-10-21" \
  --data-urlencode "created_at.gte=2026-07-01T00:00:00Z" \
  --data-urlencode "limit=100"
```

The response has the form `{"data": [...], "next_page": ...}`. Every entry has `"type": "compliance_local_session"`, a `clls_` `id`, `organization_uuid`, a nullable `workspace_id`, `user` (with `id` and a nullable `email_address`), `product_surface`, `created_at`, `updated_at`, and `tags`.